**Strict grading and usage counting**

Strict grading is the default for Claude API eval runners that re-run whole failed cases: a case that passes only on retry is graded as a fail. A runner with case-level re-runs has to decide which attempt's grade lands in the results. That decision does not affect accounting, because the usage of every attempt is counted whichever grade is kept.